**Decision Guide: Choosing a Starting Point in Windsor.ai for YouTube & Video**

The Windsor.ai for YouTube & Video plugin gives Claude access to YouTube analytics through Windsor.ai. Where to begin depends on whether setup is finished and on which channels the question concerns.

**Nothing is set up yet.** Begin with `video-get-started`. It sets up the plugin and gets you to a first answer, which includes the sign-in to the Windsor.ai video MCP server. It also covers connecting a YouTube channel or following public YouTube channels.

**You want channel numbers.** Use `video-insights`, which reports on YouTube channels through Windsor.ai. Its reports cover daily views, watch time and average view duration. They also cover likes, comments, shares and subscribers gained and lost.

**You want to know which videos did best.** This is also work for `video-insights`, which gives top videos by views, watch time or engagement.

**Your question is about one video.** The plugin can show the retention curve of a video.

**Your question is about competitors.** The plugin can compare public competitor channels that you follow, and it has a command for that job:

```
/competitor-channels
```

The command compares three things across channels: subscribers, total views and recently published videos. It applies to YouTube channels that are public and that you follow in Windsor.ai. Competitors are one example of such channels. If you do not yet follow any, return to `video-get-started`, whose setup tasks include following public channels.